Advice to run `git fetch origin <branch>` during a Claude Code ultrareview points to one specific situation. You named a base branch with `/code-review ultra <branch>`, your clone already had that branch, and no merge-base (a commit common to the base and your own branch) turned up. Claude Code asks you in that case to make sure the branch exists locally or on origin. This advice is the hint that follows the first sentence of the `Could not find merge-base` refusal.